**`/cwc-fix` in Agent Battle**

`/cwc-fix` is a command defined in `agent-battle/.claude/commands/cwc-fix.md` in the GitHub repository anthropics/cwc-workshops. Its description reads "Figure out why the Agent Battle stack isn't working and fix it". Agent Battle is a 45-minute workshop on Claude Managed Agents in which a cloud-run agent drives a local Minecraft bot over MCP. The command tells Claude to diagnose and fix the workshop infrastructure after something breaks mid-session, and to do so without touching the participant's `AGENT` config. The workshop is a demo that is not maintained.